**Prerequisites for hill-climbing a Claude-powered app**

Hill-climbing is the practice of improving an app iteratively against a fixed eval: run the eval, read the failures, change something in the codebase, run again, and repeat until the score stops moving or the budget runs out. The `/claude-api hillclimb` flow guides this loop for apps built on the Claude API.

The first prerequisite is a runnable eval script. This is a program, started from the command line, that exercises the app against a fixed set of prompts and prints a score. Without one, nothing shows whether a change helped, and the work amounts to editing and hoping. A developer who has no eval should stop, go through the `/claude-api build-eval` flow, and return once two things exist: the script and a baseline number.

The second prerequisite is trust in the measurement. A script that runs and prints a number may still report something false, so the harness (the machinery that runs and grades the cases) has to be proven sound before round 1. Climbing on a broken measurement is worse than not climbing at all. The loop "improves" an artifact of the harness, the team declares victory, and nothing real ships.

An audit of the eval addresses this risk. It covers three parts: the cases, the runner and the grader. An eval written outside `/claude-api build-eval` has not been through these checks and needs them before the loop begins. A short list of checks must pass before the first round, but that list is only a subset of the full audit checklist.